A deployment bot splits releases among helper agents, and some of their actions need a human's sign-off. Afraid of missing a request, the developer opens a separate listener for each helper, and the connection code is getting tangled.

One listener is enough in Claude Managed Agents (beta) multiagent sessions. Each helper, or subagent, runs in its own thread. When a subagent needs the client, its request is cross-posted to the primary thread, so the client only has to watch the session stream. This covers tool calls paused for approval, either under the `always_ask` permission or under `auto` when no determination was made, and it covers custom tool calls awaiting a result.

Each cross-posted request has a `session_thread_id` that identifies the originating thread, which the approval screen can use to show which helper is asking. A call that the server denies under `auto` is not cross-posted.